**Triage and routing in the MCP Security Interest Group**

The Security Interest Group of the Model Context Protocol (MCP) community performs triage and routing. It receives security topics that people raise on Discord or GitHub and hands each one to the group that owns it. Those owners include the Auth IG (the Authorization Interest Group), the Transports Working Group, the Registry Working Group, the Tool Annotations Interest Group and the SDK maintainers.